A museum's small IT team runs an exhibit research tool on Claude Haiku 4.5 through Amazon Bedrock. Their evaluations show weak answers on tangled provenance questions even after prompt work, and they copied a colleague's setting that lets the model choose its own amount of reasoning.

That setting is adaptive thinking (`thinking.type: "adaptive"`), and their model does not support it. The Claude 4.5 models (Claude Haiku 4.5, Claude Sonnet 4.5 and Claude Opus 4.5) and earlier models lack adaptive thinking. On them, extended thinking, which gives Claude time to reason before its final response, is enabled with a manual token budget. In Python:

```python
additional_model_fields["thinking"] = {
    "type": "enabled",
    "budget_tokens": thinking_budget
}
```

The budget's minimum is 1024 tokens. If the team later moves to Claude Opus 4.7 or a later model, this configuration will be rejected with a 400 error.